**Limiting a plugin to certain Claude Code versions**

Plugin authors can state which Claude Code versions their plugin works with. Since Claude Code 2.1.323, a plugin outside its stated version range is skipped in all three operations: installing, updating and loading. During an install or an update, Claude Code chooses the newest plugin version whose range fits. The author declares the range in `plugin.json`, under `engines["claude-code"]`.